The tres-onboarding skill of the TRES Finance plugin for Claude Code tells Claude to keep the kick-off and the step transitions text-only. While gathering context and presenting the roadmap, Claude is not to use show_widget, HTML widgets, interactive forms or AskUserQuestion widgets. The skill's reason is that building a widget just to ask for a name and a wallet list adds unnecessary latency. Visualizations are fine later when sub-skills need them, such as balance validation dashboards or recon gap tables.